Editing CLAUDE.md files and looking over Claude's memory from inside VS Code each got a menu entry in Claude Code 2.1.274 (September 17, 2026). For the CLAUDE.md files, open the extension's Customize menu and pick Instructions. To see the saved memories, the memory folders and the toggles for auto-memory, pick Memory from that same menu.